**Blocking Opus subagents by matching a tool parameter**

To block Opus subagents in Claude Code, a permission rule can look at what is passed to the Agent tool:

```
Agent(model:opus)
```

Here `Agent` is the tool, `model` is the input parameter and `opus` is the value to match. Wildcard matching is available through `*`. The general pattern is `Tool(param:value)`, which Claude Code 2.1.178 introduced for permission rules on June 15, 2026.